**Bringing a new team's workspace onto a telemetry destination**

A game studio has just formed a localization team with its own workspace. Mei, the studio's DevOps engineer, has been asked to include that workspace among those attached to an existing telemetry destination.

The Claude API handles this with the Add a Telemetry Destination Workspace endpoint, which adds one workspace to a telemetry destination's workspace list:

```
POST /v1/organizations/telemetry_destinations/{destination_id}/workspaces/{workspace_id}
```

Two identifiers go in the path. Mei puts the destination's ID in place of `{destination_id}` and the localization workspace's ID in place of `{workspace_id}`, then sends the request with the `POST` method. The operation adds one workspace, so if the studio later has three more to attach, she sends it once for each. To check the result, she can call `GET /v1/organizations/telemetry_destinations/{destination_id}/workspaces`, which lists the destination's workspaces newest entry first.